**I handle the "in use" and "in workspace policy" errors when deleting External Storage. Are there other endpoint-specific codes I'm missing?**

Yes, two more. In addition to `external_storage_in_use` and `external_storage_in_workspace_policy`, the Claude API's beta Delete External Storage endpoint (`DELETE /v1/organizations/external_storage/{external_storage_id}`) can return `invalid_storage_arn` with HTTP status 400 and `sandbox_egress_restricted` with HTTP status 403.

Each appears as the value of `error.details.error_code` in the response body, the same place as the two you already handle. `sandbox_egress_restricted` is the only one of the four that uses 403, so logic that inspects 400 responses alone will miss it. The general HTTP errors that any Claude API method can return are still possible as well.